Migma is an email marketing plugin for Claude that creates campaigns, welcome series and transactional emails. According to its listing on the Claude marketplace, every email it makes is built on six research-backed principles. The listing names them in this order: personalization, tone, visuals, emotion, values and clarity.